A support engineer has just joined a Slack channel where Claude is present. He wants it to look up a ticket but has no idea whether it can see the ticketing system from here, so he scrolls back through old threads looking for clues.

Asking is quicker. With Claude Tag, the Slack product on Team and Enterprise plans, what Claude can reach starts with the channel the person is in. An Owner or a Claude Tag admin configures access for all of Slack, for one workspace, or for one channel, so two channels may differ. The fastest check is to post this message in the channel:

```
@Claude what can you access from this channel?
```

When he moves to another team's channel, he should send the same question there, since the answer depends on where it is asked.